`/ship`, the Claude Code command that opens a pull request and has Claude keep working on it, shows in three ways that it isn't available in a session. It is absent from the `/` menu, typing it starts `/code-review`, or Claude Code prints `Unknown command: /ship`. If the session is a cloud session, run `/ship` from the Claude Code CLI in your local clone of the repository instead.